`Anthropic::Models::TextBlock` and `Anthropic::Models::ToolUseBlock` are classes in the Anthropic Ruby SDK for blocks in `response.content`. A text block carries `text`, and a tool-use block carries `id`, `name` and `input`. The Ruby Model Context Protocol (MCP) client tutorial sorts them by class and returns the joined text once no tools are requested:

```ruby
tool_uses = []
response.content.each do |block|
  case block
  when Anthropic::Models::TextBlock
    final_text << block.text
  when Anthropic::Models::ToolUseBlock
    tool_uses << block
  end
end

return final_text.join("\n") if tool_uses.empty?
```